**Is there a way to kick off a deployment right now through the Claude API?**

Yes. The Claude API has a beta endpoint named Run Deployment Now, which executes a deployment immediately. Send a POST request to this path, putting the deployment's identifier in place of the placeholder:

```
POST /v1/deployments/{deployment_id}/run
```

On Anthropic's own API the full URL is `https://api.anthropic.com/v1/deployments/$DEPLOYMENT_ID/run`. The endpoint is in beta, and the reference example sends `anthropic-beta: managed-agents-2026-04-01` with the call. What comes back is a `BetaManagedAgentsDeploymentRun` object, the record of that one execution of the deployment.